**Brokered token requests have no client secret**

When Claude Desktop on 3P obtains a token through the operating system's identity broker, the request goes out without a client secret. The Microsoft Entra ID app registration used by that feature therefore needs one specific setting, and granting the feature's API permissions does not replace it. Open **Authentication**, then the **Settings** tab, and look under **Web and SPA settings** (or **Advanced settings** in older versions of the portal). There, switch **Allow public client flows** to **Yes**.